After a year on the first-party Claude API, a call-center software vendor opened a second organization through AWS. The lead developer makes two assumptions: that a setting switched on in the old organization follows them over, and that if it doesn't, he can try it on one workspace and undo it later.

The setting is HIPAA readiness, and on Claude Platform on AWS both assumptions are wrong. It doesn't carry over from another Anthropic organization, so the new organization must enable it separately in the Claude Console. It applies to the whole organization, not to a single workspace. It is also permanent: after it is enabled, an administrator can't disable it.

Before enabling it, he should compare the features his products use with the feature eligibility table and read what HIPAA readiness does not cover. The HIPAA Implementation Guide lists requirements, covered features and what to confirm with an Anthropic account representative.